# Pull request: make the Python router safe for Claude Opus 4.7 and preserved thinking

**Why.** Our router on the Claude API alternates between Claude Opus 4.7 and a primary model that accepts `role: "system"` messages and has preserved thinking. On such a model, a thinking block (reasoning resent from an earlier turn) must pass the prefix check: `system`, `tools`, and earlier messages must be unchanged.

**Change 1: filter per request.** Claude Opus 4.7 rejects `role: "system"` messages with a 400 error. They stay in storage and are left out of that model's requests only.

```python
def messages_for(history, accepts_system_messages):
    if accepts_system_messages:
        return history
    return [m for m in history if m["role"] != "system"]
```

Instructions or tool changes that Opus 4.7 needs go into that request's top-level system prompt and tools. On the Claude API, this temporary rewrite is safe on models without preserved thinking, because the check skips those models and their blocks.

**Change 2: restore on return.** Requests to the primary model send the full stored history with the original system prompt and tools. Reusing the filtered version could fail the prefix check and return a 400 error.

**Change 3: thinking type.** A leftover default set `thinking: {"type": "enabled"}`, which models with preserved thinking, such as Claude Opus 5.5 and Claude Sonnet 5.6, reject with a 400 error. It now sends `"adaptive"`. Omitting `thinking` would also give adaptive thinking on these models. Any route using `"disabled"` or `"between_tools"` must be checked against the types its model accepts.

**Before merging.** Run `claude update`, then this prompt in Claude Code from this repository:

```text
/claude-api preserved-thinking-migration
```

Fix any remaining code that changes `system`, `tools`, or an earlier message between requests.